**Q: I turned telemetry off in Claude Desktop on 3P, and now plugins in Code seem to have stopped updating. Are those two things connected? Also, does the telemetry switch even cover Code?**

Yes on both counts. `disableEssentialTelemetry` and `disableNonessentialTelemetry` disable Claude Code's crash reporting and usage telemetry to Anthropic in Code sessions, just as they do in the Claude tab.

The plugin behavior is a side effect of one of them. `disableNonessentialTelemetry` also stops automatic plugin updates in local Code sessions. The exception is a user who sets Claude Code's `FORCE_AUTOUPDATE_PLUGINS` variable, in which case the key doesn't stop those updates. Check `disableAutoUpdates` as well, since that Claude Desktop on 3P key stops the same plugin updates under the same exception.